**Cross-market digital asset intelligence through natural language**

Traders, analysts and researchers sometimes need a comprehensive view of digital assets across several markets, and want to reach it in natural language. That need is the stated purpose of a connector in the Claude marketplace, whose listing says that it was built for exactly those three audiences. The connector is listed as "CoinDesk", and its full name is the CoinDesk Data & Indices Connector.